Skill scanning in Claude Desktop on third-party (3P) checks user-added skills and plugins for malicious content and gives each scan one of four results: **Pass**, **Caution**, **Blocked**, or **Not reviewed**. After **Pass** or **Caution**, the skill or plugin is available to the user. After **Blocked** or **Not reviewed**, the version that the user saved can't be used.